**Claude Tag: whose name is on the work in a direct message**

In Claude Tag, you can work with Claude in a team channel or in a direct message (DM), a conversation between you and Claude alone. The two places differ in identity. In a channel, Claude works under its own name. In a DM, it works as an extension of you. The DM is therefore the starting point when you want Claude acting under your own account, inside your own tools, on work that only you will see.

Claude in a DM runs on your own Claude account and uses your connectors, the links between that account and your tools. Through them it can read your calendar, email, and files.

Three sources of information are open to Claude in a DM:

1. **Your daily tools:** calendar, email, and files, reached through your own connectors.
2. **Workspace information:** any public channel, by search, once you name it.
3. **What you bring:** file attachments, images, or text pasted into the thread.

Claude can also take action for you from a DM, and anything it does in your tools is done under your name. If it sends an email or changes a file, that action is yours. Review the work before you let Claude send or change something.

Access through connectors is limited by your requests: Claude uses them only for what you ask. To withdraw access to a tool, disconnect that connector from the connector settings of your Claude account. Any of them can be disconnected there.